Paper and ink are expensive at a print shop whose Go order assistant lets Claude send jobs to the large-format printer. The owner wants to say yes or no to each job before anything prints, and the developer has to decide where that question goes.

The assistant uses the tool runner (beta) in the Claude API's Go SDK, which executes tool calls automatically through the `toolrunner` package. Since the runner always runs the tools, the place to deny a call is the tool's own handler, the function passed to `toolrunner.NewBetaToolFromJSONSchema`. An approval gate goes at the top of that function, ahead of the code that does the work, which here is the line that submits the print job.

When the owner says no, the gate returns an error, which Claude receives as a `tool_result` with `is_error: true`. Handlers for one turn run concurrently, so the gate must be safe to call in parallel.